"Build skills, not prompts" was the first piece of advice Daniel Jacobson, HubSpot's Director of Product Management for Developer Products, offered teams getting started with Claude Cowork. Jacobson's example was memo writing: the first memo Claude produced on request was generic, while the hundredth, written with a memo-writer skill that captured Jacobson's voice and decision frameworks, was 70% there. Jacobson's summary in Anthropic's Q&A was "Skills compound. Prompts don't."